**Q: I want one agent that reviews code, one that writes tests and one that does docs, and people on my team will call them by hand. How should I lay that out in a Claude Code plugin?**

That matches role-based organization, in which agents are arranged by their primary role. The pattern comes from the component-patterns reference in the plugin-structure skill of Anthropic's plugin-dev plugin. Its example puts four files in `agents/`:

- `code-reviewer.md` reviews code.
- `test-generator.md` generates tests.
- `documentation-writer.md` writes docs.
- `refactorer.md` refactors code.

The reference suggests this arrangement when agents have distinct, non-overlapping roles, when users invoke agents manually, and when each agent's responsibilities are clear. Your three agents have separate jobs and are called by hand, so they meet those conditions.